**`listen.public_url` and the `oidc` keys in Claude apps gateway**

`listen.public_url` in the Claude apps gateway's `gateway.yaml` is used for the identity provider (IdP) `redirect_uri` and the discovery document, and it is required unless the listen host is a loopback address. `oidc.issuer` must serve `/.well-known/openid-configuration`. `oidc.allowed_email_domains` rejects id_tokens from outside the organization. `oidc.userinfo_fallback: true` is for IdPs whose id_token omits email or groups, and it is harmless otherwise.

```yaml
listen:
  host: 0.0.0.0
  port: 8080
  public_url: https://claude-gateway.internal.example.com

oidc:
  issuer: https://login.example.com
  client_id: 0oa1example2
  client_secret: ${OIDC_CLIENT_SECRET}
  allowed_email_domains: [example.com]
  userinfo_fallback: true
```